An infrastructure engineer named Farid runs an outbound proxy that forwards only allow-listed request headers. A team that calls the Claude API to list skills asks him which Anthropic-specific headers should pass through.

For the beta List Skills endpoint, `GET /v1/skills`, three headers are accepted, each marked optional. `anthropic-version` is a string, set to `2026-10-21` in the example requests. `anthropic-beta` takes an array of AnthropicBeta values. `anthropic-workspace-id` is a string; the Claude Platform on AWS example sends it with the workspace ID. Farid adds all three names to the allow list, along with the authentication header the team uses, which for the direct Claude API example is `Authorization`:

```bash
curl https://api.anthropic.com/v1/skills \
    -H 'anthropic-version: 2026-10-21' \
    -H "Authorization: Bearer $ANTHROPIC_API_KEY"
```